Which store, with what permissions, and with what guidance: these are the choices made when attaching persistent memory (memory stores, public beta) to a new Claude Managed Agents session. Identifying the store is mandatory and is done with `memory_store_id`, a `memstore_...` value, alongside the equally mandatory `type` of `"memory_store"`. Permissions go in `access`, which falls back to `"read_write"` when omitted and otherwise can be `"read_only"`. Guidance goes in `instructions`, which may be skipped and is capped at 4,096 characters. Together they form a `memory_store` entry in `resources[]`.